**Example scenarios for non-explicit triggers**

The plugin-dev plugin's agent triggering guide (agent-development skill) gives an example for each trigger type in which the user makes no direct request. For proactive triggering, "Proactive review after writing database code" has the assistant check for SQL injection and other database-layer risks before declaring the task done. For implicit request, "Code-clarity complaint" treats a user's remark that code is confusing or hard to follow as a request to refactor for readability. For tool-usage pattern, "Post-test-edit verification" checks that tests still meet quality and coverage standards after multiple edits to test files.